# How to deploy the parent-settings locks on a Claude apps gateway fleet

Use these steps when your Claude Code managed settings contain `parentSettingsBehavior: "merge"`, the opt-in that lets a launching application such as Claude Desktop pass settings (called parent settings) to Claude Code. The goal is to keep those settings as close to restriction-only as Claude Code's filter supports.

**1. Write the managed settings file.** Include all five `allowManaged*Only` locks and their allowlists. A single lock is not enough, because no lock restricts what the others cover.

```json
{
  "forceLoginMethod": "gateway",
  "forceLoginGatewayUrl": "https://claude-gateway.internal.example.com",
  "parentSettingsBehavior": "merge",
  "allowManagedPermissionRulesOnly": true,
  "allowManagedMcpServersOnly": true,
  "allowManagedHooksOnly": true,
  "allowedMcpServers": [{ "serverUrl": "https://mcp.internal.example.com/*" }],
  "sandbox": {
    "network": {
      "allowManagedDomainsOnly": true,
      "allowedDomains": ["github.com", "*.npmjs.org"]
    },
    "filesystem": {
      "allowManagedReadPathsOnly": true,
      "denyRead": ["~/"],
      "allowRead": ["~/projects"]
    }
  }
}
```

**2. Copy all of it into your OS policy, if you have one.** An HKLM registry policy or a managed-preferences plist replaces the file for most keys by default, so the complete snippet belongs in both places. The file still matters on Windows, where Claude Code can use it when the registry can't be read.

**3. Mirror it into the gateway policy.** Add the locks, the allowlists, and the merge opt-in to the `cli` or `code` key of your Claude apps gateway policy. A client that is signed in to the gateway prefers the gateway's remote managed settings, for most keys, over the OS policy and the file alike.

**4. Leave the file on the machines.** Clients that don't connect to the gateway still depend on it.